**Keeping scripted accounts and authors out of an approval seat**

An ordinary GitHub user account run by a script or an agent, called a machine user, can take a seat meant for a person. To block it in Claude Approvals, list its login with a leading `!` in the seat's `from` list, since `humans` alone would admit it. For an account named `acme-ci`, the list is `[humans, "!pr/authors", "!acme-ci"]`. Authors are shut out by the `"!pr/authors"` entry, which covers only the authors that Approvals knows about, and for a fork's pull request the person who pushed can be missed.